**Porting mismatch handling between platforms**

Code that detects mismatched Claude structured output by reading `stop_reason: "schema_enforcement_failed"` (models later than Claude 5.5) from a 200 response needs an error path on one platform. There the request fails with a 400, or a streamed response terminates in an error that may not explain itself. With JSON outputs, the 400 carries the words "the response could not be completed to match the schema." The platform that behaves this way is Amazon Bedrock.